Ingrid's company reaches Claude through AWS. A colleague sent her a command for listing an environment's jobs that points at `api.anthropic.com` with a bearer token, and it does not match how her team signs in.

On Claude Platform on AWS, the beta List Work Items endpoint uses AWS credentials instead of the environment key, and it has its own regional URL. The request is signed with curl's `--aws-sigv4` option:

```bash
curl https://aws-external-anthropic.$AWS_REGION.api.aws/v1/environments/$ENVIRONMENT_ID/work \
    -H 'anthropic-version: 2026-10-21' \
    -H 'anthropic-beta: managed-agents-2026-04-01' \
    --aws-sigv4 "aws:amz:$AWS_REGION:aws-external-anthropic" \
    --user "$AWS_ACCESS_KEY_ID:$AWS_SECRET_ACCESS_KEY" \
    -H "x-amz-security-token: $AWS_SESSION_TOKEN" \
    -H "anthropic-workspace-id: $ANTHROPIC_AWS_WORKSPACE_ID"
```

The region appears twice, in the hostname and in the signing string. Ingrid passes her access key ID and secret access key through `--user`, her session token in `x-amz-security-token`, and her workspace ID in `anthropic-workspace-id`. The `anthropic-version` and `anthropic-beta` headers carry the same values as in the Claude API example.